Changing a cost code while Claude is still working can put the remainder of that work under the new code, so it's best to let the work finish first. This concerns chat and session tags in Claude Enterprise, which take effect from the next message and are limited to five per chat, one value apiece. Users add them through "+" then "Tags" in the message box, or through the menu on a running Cowork task's name. Typing `/tags` also works in chats, new Cowork tasks, and Claude Code 2.1.345 or later in the terminal or VS Code.